**Downtime and rollback when moving self-hosted Claude Managed Agents to 0.20.0**

*Question:* We're on 0.18.0. Can I go to 0.20.0 live, and simply revert if it goes badly?

**Answer:** Don't plan on either. Schedule a maintenance window, because your self-hosted Claude Managed Agents server is unavailable while you switch from an earlier release such as 0.18.0 to 0.20.0.

Reverting has a cost too. This upgrade includes a migration, meaning a change to the database schema, and that change can't be undone. Rolling back might therefore require you to restore a backup, and a restore loses everything that was written after the backup was taken.